Purview labels in the Compliance API, in beta for Claude Enterprise organizations, are the Microsoft sensitivity classifications a file had at upload. They are missing from file metadata, chat messages, and the Activity Feed for some content that reaches Claude only as text. Examples include text from Claude connectors, Word and PowerPoint files in a project on claude.ai, and Word and PowerPoint files in a chat where code execution is off. These are examples rather than a complete list.